**I deployed our MCP tunnel stack myself, so I assumed I'd register the connector in claude.ai too. A colleague says that's someone else's job. Who does it, and what do they need from me?**

Your colleague is right. In a Claude Enterprise MCP tunnel setup, the engineer deploys the stack, and an Owner (someone with the Owner or Primary Owner role) does the steps in claude.ai, which include adding the custom connector for each MCP server.

Hand the Owner three things: the connector URL, such as `https://docs.abc123.tunnel.anthropic.com/mcp`, the authentication settings they should choose, and the OAuth client ID if there is one. The Owner then enters the connector under **Organization settings > Connectors**.